**How the litigation-legal cold-start-interview skill frames outputs for non-lawyers**

The cold-start-interview skill of the litigation-legal plugin (anthropics/claude-for-legal) has Claude give non-lawyer users a one-time explanation, not repeated on every output. It tells them that every feature stays available: research, review, drafting and tracking. One thing that changes is the framing, since outputs are presented as research for attorney review, not as verdicts. In place of "GREEN — sign it," the user gets "here's what I found and here are the questions to ask before you sign."